**Case study: a research assistant gains a notes plugin halfway through**

An analyst is twenty turns into a session with a research assistant built on Claude Fable 5.1 and the Claude API when she enables a notes plugin. The plugin brings a search tool and a memory file scraped from earlier web reading. Preserved thinking makes this delicate, because each replayed `thinking` block is checked against an unchanged prefix.

The first implementation pushed the tool onto `tools` as a regular definition and pasted the memory into the context header in `messages[0]`. That made two breaks. The tool caused `tool_set_changed`, the pattern also seen when a provider disconnects or a permission changes. The paste caused `first_message_rewritten`, which the request-diff script `prefix_diff.py` prints as `messages[0] (user) content[j] changed at char N`, often with `system` listed in `sections`.

Each pattern has a `kind` naming what moved. `tool_set_changed` shares `tools_changed` with `tool_schema_changed`, and `first_message_rewritten` reports `blocks_modified` or `blocks_removed`. For comparison, `system_rerendered` is `system_changed`, `system_and_tools_changed` is `multiple`, `rolling_truncation` and `tail_kept` are `blocks_removed`, and `compaction_summary` is `blocks_replaced`.

The repair handled the two items separately. Declaring the tool at the start would have been simplest. As a late arrival it is appended with `defer_loading: true`, harmless while unreferenced, and announced by a `tool_addition` in an appended system message. The opening message stays frozen, and context changes normally arrive as an appended message stating the delta.

The memory is the exception to that rule. The analyst would not expect Claude to trust scraped text, so every version, the first included, reaches Claude only in a `tool_result` block. Her own style guide, which she expects Claude to follow, can go in a user message.